Installing, updating and choosing a version of the Claude API's terminal tool all rely on one curl command. Version 2.24.0, or any other listed on the anthropics/anthropic-cli GitHub releases page, is requested by adding the number after `sh -s`:

```bash
curl -fsSL https://platform.claude.com/install/ant.sh | sh -s 2.24.0
```

Without a version, the command is `curl -fsSL https://platform.claude.com/install/ant.sh | sh`. It performs the first install of the `ant` CLI, and a rerun updates a curl installation.